**Q: How can my MCP server say which software produced a response, and do I have to do it every time?**

A: Use the `io.modelcontextprotocol/serverInfo` key in the result's `_meta`. In Model Context Protocol (MCP) version 2026-07-28, the key is optional in the type, but servers SHOULD include it on every response unless they are specifically configured not to. Its value follows the `Implementation` schema, which requires `name` and `version` and leaves the other fields optional. On a result that closes a `subscriptions/listen` stream, it sits beside the subscription ID:

```json
"_meta": {
  "io.modelcontextprotocol/serverInfo": {
    "name": "ExampleServer",
    "version": "1.0.0"
  },
  "io.modelcontextprotocol/subscriptionId": "listen-1"
}
```

The value is self-reported and unverified, so clients should treat it as information for display, logging and debugging.